**Keeping session setup out of call latency**

If handshakes were timed together with tool calls, setup cost would blur the latency figures of a multi-session load test. The MCP Inspector avoids that by opening every connection requested with `--load-connections` (HTTP and SSE only) first and starting the clock afterward. The cost of connecting is still measured; look for it in the summary under `connections.connectMs`, apart from the call latency.